Kofi, a freelance web designer, gets a Claude Code error while connecting to a client's content system. It lists two web addresses, and he isn't sure whose owner to contact:

```text
Stopped an OAuth request, which can hold secrets: https://auth.example.com redirected it to https://other.example.com. Ask the owner of https://auth.example.com to remove that redirect.
```

The content system is an MCP server, and Claude Code stopped an OAuth request for it because an OAuth endpoint redirected the request. The first address in the message is the one that sent the redirect. That also holds for the other form of the message, which says an address "redirected it more than 5 times".

Kofi should ask whoever runs the first address, such as the MCP server's operator, to remove or fix the redirect. Once that is done, he tries again from `/mcp` in Claude Code.